**Finding settings, update details and date-filtered stats in Claude Code**

Three everyday lookups got simpler on January 13, 2026, with Claude Code 2.1.6. Switching statistics among Last 7 days, Last 30 days and All time took a press of `r` inside `/stats`. Seeing the auto-update channel, along with the stable and latest npm versions available, meant opening the new Updates section of `/doctor`. Narrowing the list of settings quickly was handled by the search added to `/config`.